**`Auto mode check unavailable` spinner in Claude Code**

`Auto mode check unavailable` is spinner text that Claude Code shows with a countdown in an interactive session. It appears during the wait that comes before some auto mode `gave no verdict` denials, which are issued when server-side classifier review produced no usable verdict for an action. The wait keeps Claude's next attempt from following at once. Pressing `Esc` during it interrupts the turn. When the denial arrives, the rest of its message tells Claude whether one retry can help.